A top-N ranking needs no explicit direction in the Claude platform's beta organization Analytics API: when `order_by` names a metric, sorting defaults to `desc`. For the endpoint's own sort column, the default is `asc` instead. The chosen direction acts on `order_by` if it is given, and otherwise on the endpoint's default sort field. The type expressing this direction, with the values `"asc"` and `"desc"`, is `BetaAnalyticsOrder`.